A spreadsheet-cleanup tool built on Claude Managed Agents should show its explanations as they are written, and the developer would like tool calls to trickle in the same way. The first attempt to open the stream asks for `agent.tool_use` and fails with a 400.

Incremental output comes from live previews, which are requested with the `event_deltas[]` query parameter, written once for each event type to preview. Only two values are accepted: `agent.message` and `agent.thinking`. Anything else returns a 400, and so does a request that carries more than 100 values. Tool use is never previewed. A valid request for both types looks like this:

```
GET /v1/sessions/{id}/events/stream?event_deltas[]=agent.message&event_deltas[]=agent.thinking
```

The opt-in belongs to the stream connection, not to the session, so each new connection that should receive previews has to include the parameter again.